**Q: We need neither EFS nor Enterprise Data Controls today. If we pass on the terms, do we forfeit the exemption or lose our chance to accept?**

Neither happens on Claude Platform. The data retention exemption doesn't depend on the Enterprise Frontier Safeguards (EFS, in beta) terms: eligible organizations marked **Internal use** get it whether or not you accept. With it, an organization that already has Legacy zero data retention (Legacy ZDR) can use supported Covered Models, the models that require data retention, under Legacy ZDR. It doesn't turn Legacy ZDR on, and it excludes organizations with HIPAA readiness turned on. The terms are what you accept for EFS or Enterprise Data Controls, so you can skip them now and accept them later.